**Does the compliance-check skill in Anthropic's legal plugin say GDPR bans moving personal data outside the EEA altogether?**

No, it describes a requirement for safeguards rather than a ban. Under international transfers, the `compliance-check` skill in the Legal Productivity Plugin says to ensure appropriate safeguards for transfers of personal data outside the EEA, and it names three: SCCs, adequacy decisions and BCRs. The skill also lists managing cross-border data transfer mechanisms among the common GDPR (General Data Protection Regulation) touchpoints for in-house legal teams. One of its sample inputs is "We need to process EU customer data in our US data center". The skill does not provide legal advice, and it says to verify current requirements with authoritative sources.